**Q: We run a self-hosted Agent Proxy for Claude Tag. I read that a `*` domain entry still blocks internal addresses, so it's safe for us too, correct?**

That guarantee is for Anthropic-hosted environments. There, with a `*` entry allowing every host through Agent Proxy, private and internal network addresses stay blocked, and so do cloud metadata endpoints.

A self-hosted Agent Proxy behaves differently. It turns down session requests to link-local addresses and to known cloud metadata addresses, but it will connect to private address ranges. So don't count on the proxy to keep sessions away from your private ranges. Review which hosts sessions can reach through your self-hosted proxy before adding `*` for sessions behind it.